**Troubleshooting: an MCP server seems to have no skills, or fewer than expected**

*Applies to:* hosts using the Model Context Protocol (MCP) Skills Extension as described in SEP-2640, created 2026-04-23. The proposal is Final and stands as a historical record; the current MCP specification overrides it where the protocol has since changed.

**Symptom.** Your host calls `skills/list`, the method that enumerates a server's Agent Skills (directories built around a `SKILL.md` file). The host then shows no skills, or omits one that a user knows the server provides.

**Cause 1: the listing is legitimately empty or partial.** A server that declares `io.modelcontextprotocol/skills` MUST implement `skills/list`, but its result MAY be empty. Servers with large, on-demand or otherwise unenumerable catalogs are allowed to list some skills or none. Hosts MUST NOT take such a result as proof that the server lacks skills, so remove any logic that disables skill support after an empty response.

**Cause 2: the host only loads listed skills.** If a user supplies `skill://acme/billing/refunds/SKILL.md` and your host rejects it for being unlisted, the host is at fault. Loading a skill from nothing more than its URI is a capability hosts MUST support, whether the URI came from the user, from another skill or from the server's instructions.

**Cause 3: the host filters on `skill://`.** The method returns entries for a server's skills under every URI scheme, and enumeration behaves the same for all of them. An entry such as `github://owner/repo/skills/refunds/SKILL.md` is a valid listed skill. Dropping it hides a skill the server published.

**Cause 4: the method is missing.** If the server declares the extension and does not implement `skills/list` at all, the defect is in the server.